**Limits of `ccr_session_tags_updated`**

`ccr_session_tags_updated` records tag changes on remote sessions in the Activity Feed of the Claude Compliance API (Claude Enterprise). Read it because polling sessions by `updated_at` can miss such a change. It has three limits. First, it names the changed tag keys by ID only, with no key text and no values. Second, a session moving into or out of a project doesn't produce it. Third, for a session that a chat continues in, a tag change is recorded as `claude_chat_tags_updated` instead.